**Q: Am I right that ai-governance-legal is aimed at AI governance work specifically, not legal work in general?**

Yes. The ai-governance-legal plugin, in Anthropic's claude-for-legal GitHub repository, is for people who run AI governance. The preamble of its cold-start-interview skill, the setup interview, names four kinds of work: use-case triage, impact assessments, vendor AI review and policy monitoring. That same preamble anticipates users who have landed in the wrong place. It asks "Not your area?" and points them to a different command:

```
/legal-builder-hub:related-skills-surfacer
```

So someone who runs those four workflows continues with the interview, and someone whose work lies elsewhere is directed to that command instead.